Sometimes only a single SSH host should stop running its `WorktreeCreate` hook, which Claude Desktop (18.57950.1 or later, Linux hosts) uses by default to create the working folder of a remote session with **Worktree** on. That change belongs in the host's own Claude Code managed settings, and the key to set there is `disableAllHooks`. Take care when deploying it: Claude Desktop's policy, sandbox included, can be replaced by new managed settings. The procedure titled "Add a key to Claude Code managed settings" is the one to follow.